Ahmed has named his collector in a Claude apps gateway policy with `OTEL_EXPORTER_OTLP_ENDPOINT`, but one of his two gateways produces no data at all. The address alone doesn't always switch export on.

What else the policy's `env` block needs depends on whether the gateway pushes the telemetry variables, which it does when `telemetry.forward_to` and `listen.public_url` are both set.

* **It pushes them:** enablement, selectors, and protocol are covered, and his endpoint overrides the pushed `<public_url>` value. He sets an `OTEL_*_EXPORTER` selector to `otlp` only for a signal that no `forward_to` destination enables.
* **It doesn't:** he adds `CLAUDE_CODE_ENABLE_TELEMETRY=1`, the `OTEL_*_EXPORTER` selectors (such as `OTEL_METRICS_EXPORTER`), and `OTEL_EXPORTER_OTLP_PROTOCOL=http/protobuf` himself.

His silent gateway has no `forward_to` list, so it falls in the second case. Direct export needs Claude Code v2.1.265 or later on developers' machines.